Late in a code review, Dmitri, a senior engineer at a travel booking firm, notices that a junior colleague has written one helper for every kind of Zoom support session in their iOS app. The helper always fills in the same identifier field, whichever kind of session the customer picks. Dmitri wonders whether that can be right.

According to the iOS lifecycle reference in the partner-built Zoom plugin (contact-center skill, in Anthropic's knowledge-work-plugins repository), the field is not fixed. In the Zoom Contact Center iOS SDK, the `ZoomCCItem` built at the start of service initialization is populated with either `entryId` or `apiKey`, depending on the channel type that was selected. The channel types are `.chat`, `.video`, `.ZVA` and `.scheduledCallback`.

Dmitri asks his colleague to select the channel first and then populate whichever of the two fields that channel calls for.